# Questions about settings that a Terraform edit alone can't change

These answers concern `anthropic_beta_workspace`, a resource of the Anthropic Terraform provider.

**Can the region that stores workspace data be changed later?**
No. `data_residency.workspace_geo` is fixed when the resource is created, and any plan that changes it fails. The only value on offer is "us", which is also what an omitted argument gives.

**Can an administrator switch off Anthropic's human review?**
Only with Anthropic's approval. `inference_data_privacy.human_review` has a `type` of "disabled" or "enabled", and `disabled` is the value that needs approval. Anthropic must also have enabled the organization for human review control before `human_review` is set, or the apply fails with a 400. A new workspace without the argument gets `enabled`, and an existing one keeps what it has.

```terraform
betas = ["efs-2026-10-01"]
inference_data_privacy = {
  human_review = { type = "disabled" }
}
```

**Can an organization with zero data retention set `safeguards_storage` to `internal` in Terraform?**
That change has to be made in the Console. `safeguards_storage` says where the data retained by Anthropic's safeguards systems goes. For these organizations, `none` turns retention off and detaches the field's External Storage, and changing to `external` turns retention on.

**What if an existing Workspace can't change `safeguards_storage` to `external`?**
Create a new Workspace with that storage. Without the argument, a new one would get `internal`, or `none` with zero data retention.